A response that reports 1,760 input tokens did not necessarily send a prompt of that size. With the advisor tool (beta, Claude API), the executor model can run once before consulting the advisor model and again afterward, re-sending the conversation with its earlier output included. If those runs took 412 and 1,348 input tokens and wrote 89 and 442, the reported totals are 1,760 and 531. An advisor run of 823 input and 1,612 output tokens adds nothing to them and shows up only in `usage.iterations`. Every top-level `usage` field, `cache_read_input_tokens` included, is added up across executor iterations this way.